**Timing, uniqueness and origin of a Managed Agents grant**

To decide whether a token request from Claude Managed Agents is current, new and from an allowed workspace, an authorization server reads values that Anthropic placed in the workload authorization grant (a JWT; beta, by request). The moment of issue is in `iat`, the earliest valid time in `nbf`, and the expiry in `exp`. A unique ID for spotting replays is in `jti`. The workspace where the session runs has its ID in `workspace`, such as `wrkspc_01JwQvzr7rXLA5AGx3HKfFUJ`. The value `managed_agents` is in `platform`.